**A guest is in the channel and the chosen environment isn't used**

If Claude Tag sessions in a Slack channel run on the standard environment even though an Owner picked a different one, look at whether the channel includes a guest. A guest's presence can put Claude in channel-only access, and under that access the standard environment applies whatever is configured on the channel, in channel rules, on the workspace, on the **Slack** page or as the organization default.